# The licence on the vendored qs code in anthropic-sdk-typescript

The GitHub repository anthropics/anthropic-sdk-typescript has a directory named `src/internal/qs` that contains a vendored version of neoqs, meaning a copy of that project's code kept inside the repository itself. neoqs (https://github.com/PuruVJ/neoqs) is a TypeScript rewrite of qs (https://github.com/ljharb/qs), a query string library. The directory carries its own licence file, `src/internal/qs/LICENSE.md`, which is the BSD 3-Clause License. Its notice reads "Copyright (c) 2014, Nathan LaFreniere and other contributors".

The licence opens with a grant. Redistribution and use are permitted in source and binary forms, whether or not the code has been modified, provided that three conditions are met. The first concerns source code: a redistribution must retain the copyright notice, the list of conditions and the disclaimer. The second concerns binary form: the same three items must be reproduced in the documentation and/or other materials provided with the distribution. The third concerns names: neither the copyright holder's name nor the names of its contributors may be used to endorse or promote derived products without specific prior written permission.

The disclaimer named in the first two conditions is the last paragraph of the file. It says that the copyright holders and contributors provide the software "AS IS" and that any express or implied warranties are disclaimed, including the implied warranties of merchantability and fitness for a particular purpose. It then excludes liability for direct, indirect, incidental, special, exemplary or consequential damages arising in any way out of the use of the software. That exclusion holds "EVEN IF ADVISED OF THE POSSIBILITY OF SUCH DAMAGE."